Usage credits, the pay-as-you-go option for going past included limits on Claude Pro, Max, and Ultra plans, don't change when those limits reset. While an account is running on usage credits, any session limit still resets every five hours, and weekly limits still reset once a week, as usual.